# Test plan: conversation history under the prefix check

**Scope.** Applications that call the Claude Messages API with Claude Fable 5.2 or Claude Mythos 5.2 and construct the `messages` array in their own code.

**Background.** Each request to Claude Fable 5.2 undergoes a prefix check. It fails, with a 400 error, when `system`, `tools` or earlier messages were changed mid-conversation and thinking blocks (the model's earlier reasoning) are sent back. Claude Mythos 5.2 also returns a 400 for a failed check.

**Who can skip part of this.** Code that already passes the check on Claude Opus 5.6 needs no retest for Claude Fable 5.2, which looks for the same edits. That migration has other work, such as swapping a `claude-opus-5-5` fallback model for one of Claude Fable 5.2's permitted fallback targets.

| Case | Action | Pass condition |
|---|---|---|
| Earlier-turn edits | Run the earlier-turn edit test with `claude-mythos-5-2` when that is the target model | Every `prefix_binding_mismatch` entry is fixed |
| Append-only history | Compare consecutive requests | New turns are added and old ones are untouched |
| Stable setup | Compare `system` and `tools` across turns | They stay the same while thinking blocks are returned |
| Block round trip | Store and resend a Claude Mythos 5.2 response | All `thinking` blocks return unchanged, empty ones too |
| Replay | Resend a stored Claude Mythos 5.2 conversation | It goes through the producing account or a linked one |

**Notes.** The replay case exists because the API drops Claude Mythos 5.2 thinking blocks that came from another account. The append-only case has a second benefit: the prompt cache stays warm.